Every morning Luis runs a personal script that prepares his workday. He would like its last line to bring up Claude Code in the payments repository with his usual request typed in, and he does not want to click anything in a browser.

Claude Code deep links, which are `claude-cli://` URLs, can be opened from a shell script, alias or automation. Luis calls his operating system's URL-opening command with the link as the argument: `open` on macOS, `xdg-open` on Linux, or `Start-Process` in Windows PowerShell. On his Linux desktop:

```bash
xdg-open "claude-cli://open?repo=acme/payments&q=review%20open%20PRs"
```

The command relies on the `claude-cli://` handler that Claude Code registers on the machine, so registration must already have happened. On success, a new terminal window opens with Claude Code running and the prompt pre-filled. It is sent only when Luis presses Enter.